The portfolio-rebalance-review skill in Anthropic's Claude for Financial Advisors plugin has Claude ask the advisor which system is a household's book of record when more than one could supply holdings and performance. If a custodian is among the systems in that question, Claude is to describe what each system gives and recommend neither. The skill points out that a custodian's figures cover only the accounts it holds, which means a household with accounts elsewhere gets partial totals from it.